**403, message starts `Your API key can delete this kind of`, and `error_code` is missing. Malformed response? Claude Compliance API, project delete.**

The response is legitimate, and it has no error code to read. It tells you that your key can delete projects in the new projects experience only inside its own organization, and that this organization does not hold the project. A Compliance Access Key created in claude.ai after June 2026 has exactly this limit, since it deletes such projects only in the organization where it was created.

Send the request again with a key that covers only the project's organization. Be aware that this same 403 can also appear after an earlier call already deleted the project.